**Reviewing tool activity from Claude Desktop**

To learn afterward which tool Claude used, through which connector, with what outcome, for how long, and with what approval status, an agency on Claude for Government can read that metadata in its own collector, fed by Claude Desktop's OpenTelemetry export. For traffic in transit, the agency's network proxy observes whatever is routed through it. These are the available places to inspect, since Claude for Government ships without an inline content-inspection or DLP gate.